# Code review: a script that uploads a tunnel CA certificate

A teammate proposed this shell command for registering a public CA certificate on an MCP tunnel through the Claude Admin API. The PEM value is shortened to a placeholder.

```bash
curl https://api.anthropic.com/v1/organizations/tunnels/$TUNNEL_ID/certificates \
    -H 'Content-Type: application/json' \
    -H 'anthropic-version: 2026-10-21' \
    -H 'anthropic-beta: mcp-tunnels-2026-06-22' \
    -H "Authorization: Bearer $ANTHROPIC_API_KEY" \
    -d '{"ca_certificate_pem": "<PEM certificate with \n line breaks>"}'
```

**Comment 1: the beta header does not match the path.** The URL is the Admin API's Create Tunnel Certificate endpoint, a beta endpoint that requires `mcp-tunnels-2026-05-19`. The rest of the command is right, including the JSON content type, the bearer authorization and the `ca_certificate_pem` body. The corrected line is:

```bash
    -H 'anthropic-beta: mcp-tunnels-2026-05-19' \
```

**Comment 2: is this a new integration?** This endpoint is deprecated and will be removed after a migration window. If the script is new work, it should target `/v1/tunnels` on the Claude API. That is where `anthropic-beta: mcp-tunnels-2026-06-22` belongs, together with a WIF token that carries the `workspace:manage_tunnels` scope. If the script maintains an existing integration, it can stay on the old path during the window with the `mcp-tunnels-2026-05-19` header and the `org:manage_tunnels` scope.

**Comment 3: nothing examines failures.** Besides the general HTTP errors, this call can return HTTP status 403 with the error code `sandbox_egress_restricted`. The script should read `error.details.error_code` from the response body and print it, because that field is where the code appears.